**Messaging a background session by text, shell command, or voice**

You can respond to a Claude Code background session without attaching to it. Typed text goes out with `Enter`, and a leading `!` turns the text into a Bash command. Speaking is also an option, provided voice dictation is enabled in hold mode: focus the input and hold the push-to-talk key, which also works in the dispatch input at the bottom of the screen. The place for these replies is the peek panel, opened with `Space` on a row in agent view, a research preview.